A general counsel receives a finished contract review and wants its overall shape before reading any rows: how many documents, when it ran, and where the uncertain answers cluster. The `_summary` sheet answers this. It is the fourth sheet in the workbook defined by the Excel Output Spec of the tabular-review skill, from Anthropic's corporate-legal plugin (repository anthropics/claude-for-legal).

The sheet gives the document count, the column count and the run date. For each column it counts the cells in each state: answered, not_present, unclear and needs_review. It also lists the columns that the normalization pass flagged, and it carries the verification reminder text. The per-column counts show her which questions produced the most unclear or needs_review cells.